**Environment Work in the Managed Agents SDKs**

Environment Work is a resource of Claude Managed Agents (beta) that applies to self-hosted environments. The Python and TypeScript SDKs expose it one level below environments, at `client.beta.environments.work`, with the client methods `poller`, `stats` and `stop`. They are distinct from the methods on the environment itself, such as `environments.create` and `environments.archive`.

```python
# Python (TypeScript uses the same names)
client.beta.environments.work.poller
client.beta.environments.work.stats
client.beta.environments.work.stop
```